**Q: I deleted the last entry under Allowed egress hosts, and the window now says "None, except plugins’ hosts". It used to say "Allow none". Did I remove the restriction?**

No. Removing the last host in the in-app configuration window of Claude Desktop on third-party (3P) leaves `allowedEgressHosts` as an empty list rather than unsetting it. An empty list allows no host, with one exception: the hosts that a plugin declares for its command-line tool in the sandbox of Claude's virtual machine.

Both labels describe the empty list. The window shows **None, except plugins’ hosts** in Claude Desktop 19.9903.0 and later, and it showed **Allow none** before that version. If you meant to unset the key, select **Not set** now that the list is empty.